**Q: If I set remote file downloads to `none` in Claude Desktop, does that keep server files completely out of users' reach? And what's the harm in `all`?**

`none` does not do that. In Claude Desktop on 3P, `remoteFileDownloads` (since version 5.1231.0) controls which files users can download from an SSH host or WSL in Code. The value `none` is not a security boundary, because users can still open files.

The value `all` has its own exposure. It can let users take files off a host in bulk where devices block `ssh`, and the app keeps no log of it. With no admin policy, leaving the key unset also means `all`. The third available value is `limited`.